**Q: Has Anthropic published an example of a company using the Claude Agent SDK to make an agent that builds other agents?**

A: Yes. On October 5, 2026, Anthropic published "How Cresta turned CX expertise into an agent builder on the Claude Agent SDK" on claude.com. It belongs to the series "How startups build with Claude," which looks at the decisions behind AI products. The article describes how Cresta, a customer experience (CX) company, built Conductor on the Claude Agent SDK. Conductor is an agent that helps developers build and improve other agents. The piece also covers how the Cresta team evaluates Conductor with every new Claude model.